# How to set review rules for personal connectors in Claude Tag

Members can let Claude Tag use their personal connectors, the tools on their own claude.ai accounts, for tasks they request in Slack channels. These steps set what Claude holds for review before it posts a result.

1. **Open the tab.** As an admin, go to `claude.ai/admin-settings/claude-tag` and select the **Personal connectors** tab under **Claude's access**. Settings on this tab apply to every workspace and channel.

2. **Decide on mandatory review (Enterprise plan only).** Turn on **Require human review of every message that uses personal connectors** to have Claude hold every result for the person who asked, instead of only those flagged by the sensitive-content check, which screens results for private or sensitive content. Members will then find no **Allow** option in the permission prompt and no **Auto mode** on the **Home** tab of the Claude app in Slack. If you leave it off, each member's own choice decides which results are held. The Team plan has no such switch, so members' choices decide there too.

3. **Extend the check.** **Sensitive information requiring review** shows examples of what the check looks for. An Owner can add topics under **Additional topics**, for example "Board meeting notes are confidential", and Claude holds results that touch them.

4. **Confirm model access (Enterprise plan).** Open the **Models** page at `claude.ai/admin-settings/models`, which an Owner or Admin can edit, and keep Claude Opus 5 turned on under **Model access**. Claude runs the checks on personal connector tasks on Claude Opus 5. If that model is off for the organization, Claude declines tasks that need a member's personal connectors, whichever model the thread runs on. Other channel work continues.